**New to this. Claude wrote a file in my first API call, and in the second call it's as if the file never existed. What am I missing?**

The second call needs the ID of the first call's container, the sandbox where the Claude API's code execution tool keeps its files. In the Python SDK, with `response1` as the earlier response:

```python
response2 = client.messages.create(
    container=response1.container.id,
    model="claude-opus-5-6",
    max_tokens=4096,
    messages=[{"role": "user", "content": "Summarize /tmp/results.csv"}],
    tools=[{"type": "code_execution_20250825", "name": "code_execution"}],
)
```

This preserves files. Python interpreter state persists too when you use `code_execution_20260120` or later together with programmatic tool calling. Claude Haiku 4.5 is the exception: it accepts the newer tool versions, but neither programmatic tool calling nor REPL state persistence is available on it. Reuse works until the container expires, 30 days after creation.